**Q: Parsing the stream from the cookbook's hosted research agent. What fields are on the messages where Claude is thinking or talking?**

Those are AssistantMessages. Each one streamed by the server in the Claude Cookbook's "Hosting your agent" notebook (Python Claude Agent SDK) carries `content`, `model`, `parent_tool_use_id`, `error`, `usage` and `"type": "AssistantMessage"`. The `content` list holds blocks for thinking, tool calls or text. The `usage` object has token counts such as `input_tokens`, `output_tokens`, `cache_creation_input_tokens` and `cache_read_input_tokens`. A tool call from a run on `claude-sonnet-4-6` looked like this (truncated):

```text
data: {"content": [{"id": "toolu_01LpCYD1mQgNAmiDYq55RHyC", "name": "WebSearch", "input": {"query": "AI agent trends 2026"}}], "model": "claude-sonnet-4-6", "parent_tool_use_id": null, "error": null, "usage": {"input_tokens": 685, ...
```

In that run, thinking blocks had `thinking` and `signature` keys, and text blocks had a `text` key.